A school district's wiki administrator, Tomás, holds a short list of account identifiers from Confluence Cloud. He wants to know who those people are and which groups one of them has joined.

Three calls in Confluence Cloud's v1 REST API cover this, according to the confluence-api skill's endpoint reference in Anthropic's claude-tag-plugins repository. Each takes a parameter named `accountId`. `GET /rest/api/user` fetches one user. `GET /rest/api/user/bulk` fetches several, with the identifiers given as a comma-separated list. `GET /rest/api/user/memberof` lists the groups that one user belongs to.

```
GET /rest/api/user?accountId=ACCOUNT_ID
GET /rest/api/user/memberof?accountId=ACCOUNT_ID
```

For his whole list, Tomás joins the identifiers with commas and sends a single request to `/rest/api/user/bulk`. He stays on v1 because v2 has no user endpoints yet, and every path is relative to the site's `/wiki` root.